**The first thing to do after the link button click**

Before contacting `auth.claude.com`, your back end generates two values and saves them against the current browser session and the customer's record. One is `state`. The other is a random secret that shows this approval began at your back end, called the PKCE code verifier. Both belong in back end storage, and producing them is the opening action when a customer clicks the link button in Linked billing (Claude Platform OAuth, beta).